A property-management assistant puts failed token renewals on a general job queue that retries after five minutes. The next morning, one landlord's requests can no longer be billed to them, and the account shows as **Unlinked**.

The delayed retry caused it. With Linked billing in Claude Platform OAuth (beta), a refresh at `auth.claude.com` replaces the refresh token that was sent. Sending that replaced token more than 30 seconds later gets `invalid_grant` and ends the connection between the customer's Claude organization and your user profile. Every token is revoked, and nothing can bill the customer until they link again.

To recover, ask the landlord to link again. To prevent a repeat, take refreshes off the generic retry queue. When a first attempt might have worked, such as after a network drop once the request went out, resend only once and immediately, so that it arrives within the 30 seconds.